Which version of the desktop app are you running, and on which operating system? What is the exact wording of the error, and which logs relate to it? Those four answers are what to include when you report a problem with Claude Desktop, including its Code tab for Claude Code. Log excerpts can expose file paths and other details of your environment, so look them over before sharing them in a public issue.